A developer writing a Python service for a student housing marketplace has the fields she wants from sublease agreements scattered through chat messages and comments. She needs one tidy place in code that says what each summary should cover.

A pattern for legal summarization with Claude is to define the wanted details as a Python list of strings named `details_to_extract`. Each string names a category and lists its sub-items in parentheses:

```python
details_to_extract = [
    "Parties involved (sublessor, sublessee, and original lessor)",
    "Property details (address, description, and permitted use)",
    "Term and rent (start date, end date, monthly rent, and security deposit)",
]
```

The list matters because no document has one correct summary, and Claude can have difficulty choosing what to include without clear direction. Writing out categories and sub-items identifies the specific information that the summary should hold.